**I turned on `allowManagedMcpServersOnly` and assumed every MCP server would be blocked in Claude Code. They still run. What did I miss?**

Probably the list. `allowManagedMcpServersOnly` is the lock on the MCP allowlist, and it blocks servers only when an `allowedMcpServers` list is supplied by a managed source or by parent settings. Parent settings are the managed settings passed in by an application that launches Claude Code, such as Claude Desktop or an IDE extension. This behavior requires Claude Code v2.1.273 or later.

The lock and the list can live in different places. A `true` in any admin source (remote settings, an MDM or OS-level policy, or a managed settings file) switches the lock on. While it's on, the managed `allowedMcpServers` list is taken from the highest-ranked admin source that sets one.